**Making a new AI impact assessment match the team's earlier ones**

A new AI impact assessment should resemble the others a legal team writes. To achieve that, the ai-governance-legal plugin in anthropics/claude-for-legal learns a structure from a seed impact assessment, the team's reference example, during the cold-start interview on first run. A default structure stands in only when nothing was captured. The instruction telling Claude to use the learned structure when it exists belongs to the plugin's `aia-generation` skill.